Input files for a hillclimb eval report on Claude Platform do not have to match the v2 state schema, since that schema covers the adapter's output only. One harness may write the case id in `results.jsonl` as `id`, another as `prompt_id`, a third as `case_id`, and each spelling works. A `_state.json` lacking a `metrics` list also works: the metrics are taken from all the `grade` keys combined. This tolerance belongs to the built-in adapter's `adapter.load()`.